**Who decides how long Claude Haiku 5.5 reasons about a request: my code or the model?**

Both have a part. Claude Haiku 5.5 (`claude-haiku-5-5`) has adaptive thinking on by default, which means the model determines for itself when to think and how much. Your code influences that decision through the `effort` parameter, which steers how deep the thinking goes. On the Claude API, `effort` defaults to `medium` for this model.

Adaptive thinking is different from extended thinking, the manual `budget_tokens` mode found on earlier models. Keep in mind that thinking effort is one of the things that determines actual latency, together with prompt length and output length, so the level you pick also affects response time.